**Q: I assumed we'd have to give everyone root on our dev servers so that Claude Desktop on 3P can install its remote pieces over SSH. Is that right?**

No. On a Linux or macOS host, installing and starting the remote server and the Claude Code engine needs no `sudo`. For an SSH remote session, which is a Code session whose engine runs on another machine, Claude Desktop on third-party (3P) places both components under `~/.claude/remote/` in the SSH user's home directory, and they run as that user. It is still worth reviewing whatever rights the SSH user already has on the host, `sudo` rules included, because the engine and the shell commands that it starts run under that account. The feature needs Claude Desktop 1.40609.0 or later.